A version number travels with the agent ID when a Go program needs a Claude Managed Agents session fixed to one specific agent version. The two values are packed into `anthropic.BetaManagedAgentsAgentParams`, with the version wrapped by `anthropic.Int`. The field of the beta union `anthropic.BetaSessionNewParamsAgentUnion` that receives them depends on the SDK release: it is `OfBetaManagedAgentsAgents` up to and including Go SDK 2.16.0, and `OfBetaManagedAgentsAgent` in later releases, as below.

```go
pinned := &anthropic.BetaManagedAgentsAgentParams{
    ID:      agent.ID,
    Version: anthropic.Int(agent.Version),
}
session, err := client.Beta.Sessions.New(ctx, anthropic.BetaSessionNewParams{
    Agent:         anthropic.BetaSessionNewParamsAgentUnion{OfBetaManagedAgentsAgent: pinned},
    EnvironmentID: environment.ID,
})
```